Enabling server-executed tools in a Claude API request does not imply one operation per request. These tools, which Anthropic runs, have their own loop, so a single request might set off several web searches or several code executions before any response returns to the application. When the response does arrive, its `server_tool_use` blocks show what ran and what came back.